A skill supplied by an MCP server can load in Claude Code with no approval request when the session is in auto mode (the default) or bypass mode. This holds even if the skill has changed, unless an ask rule or the Ask setting on the connector applies. Anthropic described this behavior in its November 24, 2026 changelog entry for the Skills over MCP beta.